Whether a CLAUDE.md file still matches the code it describes is worth up to 15 points in an audit. Three conditions earn the maximum: the documented commands behave as written, the file references are accurate, and the stated tech stack is up to date. Minor staleness in a mostly current file leaves 10 points, several outdated references leave 5, and severe outdatedness leaves none. The claude-md-improver skill of the CLAUDE.md Management plugin labels this rubric criterion Currency.